At a dental supply distributor, a developer runs a Python script from her terminal whenever a clinic's support ticket needs sorting. The script calls the Claude API and labels the ticket's intent, and she now wants it working without her.

Her first step is to find out which APIs the company's support ticketing system provides, because those APIs decide how a Claude-based ticket router connects. In a push-based design, the ticketing system sends a webhook event to a routing service. In a pull-based design, her code fetches the latest tickets on a schedule. A system that can send webhooks makes push possible, while one whose API only lets her retrieve tickets points to pull.

The terminal script cannot stay as it is under either design. Push-based and pull-based integration both require her to wrap the script in a service.